A growth manager at a US software company is deciding whether to translate her product before anyone abroad asks for it, or to wait for demand. She looks for an education company's experience.

StudyFetch followed demand. Anthropic's case study says the Claude-powered learning platform supports learning in over 20 languages and reaches far beyond the US. CEO and co-founder Esan Durrani explained the order of events: "Our global expansion happened organically." The trigger was what users asked for. "When we saw thousands of requests for multiple language support, we knew we had to serve these students," he said. In StudyFetch's case, then, the requests came first and the decision to serve those students followed. The case study lists 20+ language support among the things StudyFetch achieved with Claude.